Compared with the basic Analytics dashboard in the Claude Console, the Claude Code Analytics API gives an organization more detail about its Claude Code usage. Compared with the OpenTelemetry integration, it involves less complexity. The API delivers daily aggregated metrics through a single Admin API endpoint, `/v1/organizations/usage_report/claude_code`, which makes it the middle option among these three ways to monitor Claude Code.